Two new data paths were all that Box added to bring document generation into the Box Agent: file upload going in and file download coming out. Instead of creating a separate route, the team used its existing production gateway for large language model requests, which takes care of logging, request counting and access control. According to Box's Darryl Sladden, file versioning and ownership did not change. Anthropic's case study describes changing as little as possible as the principle behind Box's integration of the Skills API.